**Design note: keeping time out of the system prompts**

The Claude Cookbook's notebook on multi-agent teams under latency pressure (Python, Messages API) splits its wording into two layers: system prompts that describe roles, and an optional sentence that adds urgency.

`LEAD_SYSTEM` describes the lead agent's job. It may work on the task itself, and it may spawn up to `MAX_HELPERS` helper agents with `create_subagents`. It gathers their reports with `wait_for_message` and redirects a helper with `send_message`. It is told to decompose the task, delegate the independent parts, check what comes back, and end with a short final answer whose first line states the answer. `HELPER_SYSTEM` tells a helper to do exactly what its brief asks and to reply with the answer first and the key evidence after it.

Neither prompt says anything about time. Urgency lives in a separate constant:

```python
TIME_MATTERS = (
    "\n\nTime matters here: do not spend time that can be avoided, and the earlier a correct "
    "result is obtained, the better."
)
```

With `latency_pressure=True`, this text is added once to the end of the lead's task and once to the end of each helper's brief. Since the role prompts stay identical across runs, the sentence is the one difference between stock and pressured prompts. The authors experimented with several phrasings and settled on this one as an acceptable trade between latency and quality.

A latency budget follows the same restraint and adds no sentence at all. Its only signal is the second figure on the elapsed-time line shown before each turn, for example `[elapsed 252s / 600s]`.

The default model is `claude-fable-5-1`; on Claude Opus 5 and earlier models the approach has not been fully tested, and results may differ.